**Code review: a smoke-test script using the MCP Inspector CLI**

This script checks a Model Context Protocol server with `mcp-inspector --cli`, where `<server>` stands for the connection target.

```bash
# 1
mcp-inspector --cli <server> --method tools/list | jq '.result.tools[].name'
# 2
mcp-inspector --cli <server> --method tools/call --tool-name mytool \
  --tool-args-json '{"zip":"10001"}' --tool-arg count=1
# 3
mcp-inspector --cli <server> --method tools/list --app-info --format json
# 4
mcp-inspector --cli <server> --method tools/list --output tools.txt --output-format raw
# 5
mcp-inspector --cli <server> --method prompts/get --prompt-name quote \
  --prompt-args price=1.50
```

**Command 1** pipes the default `--format text`, which is pretty-printed for people. Add `--format json` so that `jq` receives one banner-free JSON object on stdout.

**Command 2** mixes two mutually exclusive flags. Move everything into the object: `--tool-args-json '{"zip":"10001","count":1}'`. That flag skips `key=value` parsing, but schema conversion still applies to string values. The zip code stays a string only if the tool's schema types `zip` as a string or leaves it undeclared.

**Command 3** probes each tool for an MCP App UI, and `--format json` changes nothing here. The `tools/list --app-info` combination always emits NDJSON, one line per tool, and the format flag reshapes only the single-tool output of `tools/call --app-info`. Filter the lines with something like `jq -c 'select(.hasApp)'`.

**Command 4** asks for a form that `tools/list` doesn't have. Only `tools/call` and `resources/read` support `raw`, which writes the text of text blocks or the decoded bytes of a single image, audio or blob block. Drop `--output-format raw`.

**Command 5** is correct as written. Prompt arguments are always strings and are sent verbatim, so the server gets `"1.50"`. An empty `q=` would send `""`.